**Seeing every channel set up for Claude in a Slack workspace**

An admin who wants a list of all the channels set up for Claude Tag in one Slack workspace needs only the workspace ID that Slack uses, such as `T01ABCD2EFG`. Organizations on a Claude Enterprise plan can get that list from the beta Claude Tag API:

```bash
curl \
  "https://api.anthropic.com/v1/organizations/claude_tag/slack_channels?slack_workspace_id=T01ABCD2EFG" \
  -H "x-api-key: $ANTHROPIC_API_KEY" \
  -H "anthropic-version: 2026-10-21" \
  -H "anthropic-beta: experimental-claude-tag-2026-10-21"
```

This is `GET /slack_channels` with `slack_workspace_id` set and `slack_channel_id` left out. Adding `slack_channel_id` would turn the same call into a lookup of one channel.